Where does a failed search show up when Claude uses the web search tool through the Messages API? Not in the status line, which still reads 200 for success. A monitoring job that wants to count search failures, rate limiting included, has to open the body of each response and inspect its `web_search_tool_result` blocks, because the error is recorded there:

```json
{
  "type": "web_search_tool_result",
  "tool_use_id": "srvtoolu_a93jad",
  "content": {
    "type": "web_search_tool_result_error",
    "error_code": "unavailable"
  }
}
```

Organizations whose administrator turned web search off see a 400 `invalid_request_error` for the whole request instead.